**In the VS Code extension's new look, where do my later messages go when I rewind? Also, I'm nervous about hitting Up and losing a long draft.**

Both were addressed in Claude Code 2.1.339 (December 7, 2026), for the extension's new look. Rewinding a session was changed so that you carry on in the same tab, and the messages that came after the rewind point are kept in an archived copy.

As for your draft, the Up key was changed to leave it in place; it no longer swaps what you've typed for an earlier prompt. Keep in mind that these two changes were made for the new look, the panel style controlled by the `claudeCode.newLook` setting.